**My savings from a multimodel Claude setup look nothing like Anthropic's published results. Did I do something wrong?**

Not necessarily, because those numbers are expected to move. Anthropic's cost-and-intelligence figures use list prices from the time each measurement was taken, and they drift as models and prices change. Three properties of your workload shift them as well: your escalation rate (how often a smaller model passes a decision to a stronger one), how cleanly your tasks split into parts, and how long your transcripts are. A gap between your result and a published one can come from any of these. Measure cost and quality on your own workload and base decisions on that.